A school timetable builder sets `max_tokens` to just the length of a finished schedule. After the developer let Claude reason before answering, that amount stopped being enough, and consumption now swings between schools of similar size.

On the Claude API, thinking tokens (the reasoning Claude generates in a turn) are a subset of the `max_tokens` parameter. They don't get a separate allowance, so reasoning and the visible schedule share that amount. Thinking tokens also count toward the context window limit and toward rate limits, and they are billed as output tokens.

The swings come from adaptive thinking, in which Claude determines its thinking allocation dynamically, so usage varies from request to request. The developer should set `max_tokens` to cover reasoning plus the schedule, plan rate limit headroom for a variable amount, and read each response's `usage` field to see actual consumption.